"Many-image requests" is the phrase to look for in an `invalid_request_error` from the Claude API when an image is rejected for its dimensions. It signals that the request held more than 20 images, which put all of them under a stricter per-image dimension limit, and that an image exceeded it. The error message states the current limit in pixels. Two remedies work on all platforms: resize each image so neither dimension goes above 3,000 px, or send 20 or fewer image and document blocks.